At the end of each season, a youth soccer league's fixture-planning agent marks its conversations as archived. The volunteer developer assumes that they will expire by themselves, yet conversations from three seasons ago are still there.

Self-hosted Claude Managed Agents has no expiry for sessions. The server never deletes one because of its age, whether it's archived or not, so a session and its history remain in your database until you delete them.

The fix is an end-of-season job that deletes old sessions through the API. Each delete removes the session and its history from the database, but the server keeps the session's ID. The job has to handle a refusal, since the server can refuse the delete while a session is running. Copies elsewhere, such as database backups and exported logs, aren't reached by the delete.